# Review comments on a draft MCP SEP

The following comments are from a sponsor's informal review of a hypothetical Standards Track Specification Enhancement Proposal (SEP) for the Model Context Protocol (MCP). The draft changes a message format in a way that breaks existing implementations.

**Structure.** Your headings jump from Specification to Reference Implementation. The layout in `seps/TEMPLATE.md` is a preamble followed by Abstract, Motivation, Specification, Rationale, Backward Compatibility, Security Implications and Reference Implementation. Please restore the missing ones. The Abstract runs to two pages, and it should be roughly 200 words.

**Motivation.** One sentence saying the change "would be cleaner" does not make the case. Insufficient Motivation is grounds for rejection without any other defect, so this is the first thing to fix.

**Specification.** Two teams reading this text separately would build different things. The bar is enough detail for independent implementations that interoperate.

**Rationale.** The working group discussed other designs, yet none appear. Record those alternatives, the objections that came up and the evidence of consensus.

**Backward Compatibility.** This proposal introduces an incompatibility, which makes the section mandatory. State how severe the break is and describe the migration path.

**Security Implications.** You dropped the heading because you see no impact. Put it back. The implications have to be stated explicitly, and that includes saying so when there are none.

**Conformance scenario (non-blocking).** Since the change affects observable protocol behavior, a scenario in the MCP conformance repository will be needed before `final`. You are encouraged to write it ahead of Core Maintainer review, but it is not required at that stage.